**Q: My understanding is that in TRES Finance, Cost Basis Roll Forward is the report that shows movement from opening to closing cost basis, and the lot-by-lot view lives elsewhere. Correct?**

That's correct. The `tres-report-advisor` skill in the TRES Finance plugin for Claude Code names three cost basis reports with separate jobs. Cost Basis Roll Forward (`COST_BASIS_ROLL_FORWARD`) covers opening-to-closing cost basis movement. Individual tax lots with their unrealized gains are in Cost Basis Stack Per Wallet, whose API type is `COST_BASIS_STACK_PER_ACCOUNT`; note that the identifier says "account" although the report name says "wallet". The third, Cost Basis Inventory (`COST_BASIS_INVENTORY`), shows how acquisitions build the cost basis stack. The API type is the identifier a user or an automation passes to generate a report programmatically.